**A conversation at the whiteboard: agents, sessions and returned values**

A new engineer asked a teammate why the team's Go service made two calls to start work with Claude Managed Agents (the `client.Beta` part of Anthropic's Go SDK).

"They create different things," the teammate said. "`client.Beta.Agents.New` takes `anthropic.BetaAgentNewParams` and creates an agent, which is reusable and versioned. `client.Beta.Sessions.New` takes `anthropic.BetaSessionNewParams` and starts a session that points at that agent. The agent must exist first. We create it during setup and store its ID, so it never gets created in the request path."

"What do I keep from the first call?"

"The returned object has `agent.ID` and `agent.Version`. Passing both ties the session to that exact version." She wrote it out:

```go
session, err := client.Beta.Sessions.New(ctx, anthropic.BetaSessionNewParams{
    Agent: anthropic.BetaSessionNewParamsAgentUnion{
        OfBetaManagedAgentsAgent: &anthropic.BetaManagedAgentsAgentParams{
            ID:      agent.ID,
            Version: anthropic.Int(agent.Version),
        },
    },
    EnvironmentID: environment.ID,
})
if err != nil {
    panic(err)
}
fmt.Printf("Session ID: %s, status: %s\n", session.ID, session.Status)
fmt.Printf("Trace: https://platform.claude.com/workspaces/default/agents/sessions/%s\n", session.ID)
```

"Watch the field name," she added. "In Go SDK 2.16.0 and earlier it is plural, `OfBetaManagedAgentsAgents`."

"And the two print statements?"

"The session object gives you `session.ID` and `session.Status`. The ID also completes the address of the session's trace. Our key happens to be in the Default workspace, which is why the URL says `default`. With a key from a different workspace, you would replace that word with the workspace ID."